**Questions and answers: turning on cache diagnostics for Claude**

Cache diagnostics is the Claude Messages API feature, enabled by sending a `diagnostics` object to `/v1/messages`, that reports where a request diverged from a previous one and so explains prompt cache misses.

*Which models and platforms support it?*
Every model supports it through the Messages API, both on the Claude API and on Claude Models on Google Cloud (Anthropic managed). Managed Agents does not offer it.

*Could adding it make a request fail?*
No. It runs on a best-effort basis and neither blocks nor fails the request. If no diagnostic information can be provided, the result is the type `unavailable`, or `cache_miss_reason: null` when the comparison had not finished.

*Does the API keep anything about my request?*
It keeps a fingerprint, and only for requests that include the `diagnostics` object. The fingerprint is made up solely of cryptographic hashes and token-count estimates. It is stored under the response `id`, limited to your organization and workspace, expires after a short period and serves no other purpose.

*Are my prompts or Claude's replies stored for this feature?*
Anthropic does not store the raw text of either one for cache diagnostics. Only the fingerprint is retained, briefly, so that the next request can be compared against it.

*Is it eligible for zero data retention (ZDR)?*
Yes, on a qualified basis, and restrictions apply to Covered Models.

*Is it HIPAA eligible?*
No. ZDR eligibility and HIPAA eligibility are separate, and cache diagnostics is not HIPAA eligible.